`feed_messages` adds follow-up messages between turns of the Ruby SDK's tool runner, the beta helper that runs tools when Claude calls them. It takes a splat, not an array. It is paired with `next_message`, which runs one step and appends the assistant message and tool result to `runner.params[:messages]` before it returns. `runner.params.update(...)` alters request parameters in place, and `run_until_finished` completes the loop.

```ruby
runner = client.beta.messages.tool_runner(
  model: Anthropic::Model::CLAUDE_OPUS_5_6,
  max_tokens: 1024,
  max_iterations: 10,
  tools: [GetWeather.new],
  messages: [{role: "user", content: "What's the weather in San Francisco?"}]
)

message = runner.next_message
runner.feed_messages({role: "user", content: "Also check Boston."})
runner.params.update(max_tokens: 2048)
runner.run_until_finished
```